**Q: I'm new to advisor tech and saw that Zocks works with Claude. What does Zocks say the combination brings?**

A: Mark Gilbert, CEO and Co-founder of Zocks, is quoted on Anthropic's Claude for Financial Advisors page. He said that the expanded collaboration between Claude and Zocks "brings together data and personal client context that used to be fragmented across sources and systems." As a result, he said, every task and analysis through Claude is grounded in a more complete understanding of the client. Gilbert also said that enterprise firms get greater flexibility to build AI workflows around how their advisors actually work. His starting point was that good financial advice depends on knowing what's going on in a client's life, not just what's in their accounts.